**A plugin's hook suddenly runs in a Code session**

After an update, a backend developer sees an unfamiliar hook fire during a Code session in Claude Desktop. He traces it to a plugin from a marketplace that he added months ago in the Claude tab and never set up for coding. His company runs a third-party (3P) deployment.

Claude Desktop v20.12914.0 (2026-12-31) explains it. That version brought plugins from marketplaces that users add in the Claude tab to Code sessions on the same computer, including marketplaces added before the update. The plugins' hooks and programs then run in Code sessions too. Some plugins stay in the Claude tab alone, so not every plugin appears there.

An administrator who wants to keep all of these plugins out of Code sessions limits marketplaces in Claude Code's managed settings.